From a well-connected office, a developer benchmarks a crop-scouting assistant that agronomists use on rural mobile networks. The timer starts once the request has gone out, failed attempts are filtered away, and the change to new-messages-only uploads on the Claude API shows no effect.

The test misses the very cost that a message thread removes, which is re-uploading the conversation on calls after the first. A valid timing starts the clock before the request is sent and runs over production's uplink, here the rural connection. Time to first token (TTFT), the wait until output begins, is read over the calls after each conversation's first. Failed continues (follow-up calls on the thread) and retries are counted in.

Request bytes per call are recorded beside the seconds, because bytes vary far less than seconds do. Prompt caching stays on in both versions being compared.